A supervising professor at a law school housing clinic is about to meet a new group of students and would like them to learn the clinic's own procedures before anyone sits across from a real client. The `ramp` skill in Claude for Law School Clinics, the legal-clinic plugin in Anthropic's GitHub repository anthropics/claude-for-legal, is built for this semester onboarding. It covers clinic procedures, a walkthrough of the plugin's tools, and practice exercises that come before real cases.

The teaching material is the professor's own. During cold-start, the plugin's initial setup, the professor uploads the clinic handbook, the filing guides and the local rules. The ramp skill reads those documents and teaches them interactively, so that students try the tools in a low-stakes setting before a real client is involved. Each student starts it with `/legal-clinic:ramp`.